Code that cached correctly on the Claude API when first written gives no assurance about later versions. Someone inserts a dynamic field into the system prompt, or ships history rewriting, or lets the tool list become nondeterministic, and from then on every request misses the prompt cache. Months may go by unnoticed. This pattern is a caching regression, and the defense is rechecking `usage` fields such as `cache_read_input_tokens` whenever prompt-assembly code is modified.